**Timeline: What the Scientific-Problem-Selection Skill Expects a Scientist to Gain**

The bio-research plugin in Anthropic's knowledge-work-plugins GitHub repository includes a skill called scientific-problem-selection, a conversational framework that helps scientists choose research problems, troubleshoot stuck projects and make strategic decisions. The skill states what it expects a scientist to gain at three points in time. These are the skill's own expectations.

**Immediately after completing the workflow.** The workflow is the skill's chain of nine component skills, which runs from idea generation through risk assessment to an integrated plan. Once it is finished, five outcomes are expected:

1. A clear project vision
2. An honest risk assessment
3. Contingency plans
4. Communication materials that are ready
5. Confidence in the problem choice

**At 6 months.** The list shrinks to three items, each concerning how the scientist works once the project is under way. Decisions come faster because the scientist has a framework for making them. Adversity is handled productively. No existential crises occur, and the reason the skill gives is that risks have been mitigated.

**At 2 years.** Four outcomes describe the longest horizon. The scientist has published results or made strong progress, has avoided dead-end projects, has a career aligned with their goals, and has time well-spent to show for it.

Counted in order, the timeline holds five outcomes at completion, three at the 6-month mark and four at the 2-year mark. The first group describes what the scientist has in hand when planning ends, the second describes decisions and setbacks during the project, and the third describes results and career.